An engagement manager at a security firm has a fixed window to assess a client's sprawling software, and her engineers cannot read it all before time runs out. She wonders whether simply scanning more files would solve the problem.

Booz Allen faced the same limit. The company builds and deploys technology for defense, civil, national security and commercial missions, and its security assessments run for a fixed period. Anthropic's article of October 6, 2026 notes that wider coverage alone wouldn't close the gap. Real attacks usually chain small weaknesses across code, configuration, identity and deployment settings, and tracing those connections by hand across a large portfolio is slow even for a skilled operator.

Booz Allen used Claude Mythos Preview for both needs. It reviewed far more software than a short engagement window would normally allow, and it identified weaknesses that could be strung together into exploit chains, meaning paths built from several individually minor weaknesses.